Omar is writing a small server that forwards build failures from his CI system into the Claude Code session where he is debugging. When he tries it with `--channels`, Claude Code starts but his server never registers, because it isn't an approved plugin.

He is building a custom Claude Code channel, an MCP server that pushes events into a running session. During the research preview, `--channels` accepts only allowlisted plugins, so work in progress is tested with `--dangerously-load-development-channels`. The flag takes either of two forms:

```bash
claude --dangerously-load-development-channels plugin:<name>@<marketplace>
claude --dangerously-load-development-channels server:<name>
```

The flag doesn't appear in `claude --help` during the preview, but it works. If Omar's organization requires the managed setting `channelsEnabled` and it is off or unset, the development flag is blocked as well.